# Code review: a per-minute usage request

A teammate maintains a dashboard on the Claude API's legacy per-user token report, `GET /v1/organizations/analytics/user_usage_report`, available on Claude Enterprise with a `read:analytics` key. The proposed request was meant to chart twenty users:

```http
GET /v1/organizations/analytics/user_usage_report?starting_at=2025-12-30T00:00:00&bucket_width=1m&limit=20
```

**`starting_at` has two problems.** It must be a timezone-aware RFC 3339 value, and this one has no offset. It also falls before 2026-01-01T00:00:00Z, the earliest start allowed. Keep the second bound in mind too: on the first page, the start's UTC day may be at most 456 days before today's UTC day. The start itself is inclusive.

**`ending_at` is missing.** Ordinarily it is optional and defaults to the earlier of now and `starting_at` + 31 days, with 31 days as the longest range. Once `bucket_width` is set to `1d`, `1h` or `1m`, it becomes required, and `1m` narrows the maximum range to 24 hours. The end is exclusive, so write the next midnight. A value like 23:59:59 would be counted as the start of the next minute anyway.

**`limit=20` does not mean twenty users.** The limit counts rows, and rows are actor × time bucket × dimension combinations. Each minute in which a user had usage produces its own row with `starting_at` and `ending_at` filled in, so one active person could fill the page. Raise `limit` (the maximum is 1000) and follow the cursor by passing `next_page` as `page`.

Revised request:

```http
GET /v1/organizations/analytics/user_usage_report?starting_at=2026-03-10T00:00:00Z&ending_at=2026-03-11T00:00:00Z&bucket_width=1m&limit=1000
```